# Troubleshooting: a List Message Batches call fails

This entry applies to `GET /v1/messages/batches`, the List Message Batches endpoint, on the Claude API and on Claude Platform on AWS.

## The response has HTTP status 400

Read the response body and look at `error.details.error_code`. Two codes are listed for this endpoint, and both come with status 400:

- `claude_code_key_creator_not_member`
- `organization_on_hold`

Since they share a status, the HTTP status alone cannot tell them apart, and error handling should branch on the code value. These two codes are not the only possible failures. Like any method, the endpoint can also return the Claude API's general HTTP errors, so keep a fallback branch.

## Checking header names

The endpoint defines two optional headers, each taking a string: `anthropic-version` and `anthropic-workspace-id`. Confirm the spelling of whichever you send.

## Checking a request to Claude Platform on AWS

On AWS, the request is signed with AWS SigV4 and carries the workspace ID in a header. Compare your command with this form:

```bash
curl https://aws-external-anthropic.$AWS_REGION.api.aws/v1/messages/batches \
    -H 'anthropic-version: 2026-10-21' \
    --aws-sigv4 "aws:amz:$AWS_REGION:aws-external-anthropic" \
    --user "$AWS_ACCESS_KEY_ID:$AWS_SECRET_ACCESS_KEY" \
    -H "x-amz-security-token: $AWS_SESSION_TOKEN" \
    -H "anthropic-workspace-id: $ANTHROPIC_AWS_WORKSPACE_ID"
```

Go through the pieces one at a time:

1. `$AWS_REGION` appears twice, once in the host and once in the `--aws-sigv4` string.
2. The signing string ends with `aws-external-anthropic`.
3. `--user` joins the access key ID and the secret access key with a colon.
4. The session token travels in `x-amz-security-token`.
5. `anthropic-workspace-id` holds `$ANTHROPIC_AWS_WORKSPACE_ID`.